A learning and development lead at a logistics firm is planning AI training for staff. He has two Claude Academy offerings in front of him and wonders whether they overlap, so that one could be dropped.

They are meant to be read as a single system with two sides. The AI Fluency Framework, known as the 4Ds, describes human competencies, the skills a person brings to collaborating with AI. The AI Capabilities and Limitations course describes machine properties, and these are exactly the properties that the human competencies respond to. For his training plan, this means the two are complementary: the 4Ds cover what his staff do, and AI Capabilities and Limitations covers how the AI is able to work with them.